**When are advisor cache entries written and read?**

*I've enabled caching on the advisor tool and want to understand the mechanics. My guess was that only the very first consultation writes to the cache and that's it.*

Every call writes. With `caching` set on the definition of the Claude API advisor tool (beta), each call to the advisor model writes a cache entry at the TTL (time to live) that you configured:

```json
"caching": {"type": "ephemeral", "ttl": "5m"}
```

Later advisor calls in the same conversation then read the stable prefix, the unchanged leading part of the advisor's prompt. The TTL is `"5m"` by default or `"1h"`. This setting concerns the advisor's own prompt, and none of these writes or reads take place when `caching` is omitted from the tool definition.